**Stopping event export for new Cowork sessions**

An admin on a Team or Enterprise plan who wants new chats and new Cowork cloud sessions to stop sending OpenTelemetry events can remove the collector settings in one action. Where the Content capture checkboxes appear, the same action drops that selection too. The effect can lag on users' computers: a new Cowork session there may still export to the old collector while Claude Desktop hasn't yet loaded the change. The control is the Clear button, found in Organization settings > Data and privacy under Monitoring.